Memory, disk space and network are three properties specified for a cloud sandbox, the isolated Linux container used by `cloud` environments in Claude Managed Agents (beta):

| Property | Value |
| --- | --- |
| Memory | Up to 8 GB |
| Disk space | Up to 10 GB |
| Network | `unrestricted` or `limited` |

The memory and disk figures are maximums. The network mode is set on each environment. Self-hosted sandboxes are not covered by these values.